# Field guide: what Claude Desktop does while you wait or step away

Claude Desktop v4.23118.0 (2026-11-05) changed four behaviors that show up during idle time.

**The status line.** In third-party (3P) deployments, the line in Cowork and Chat that shows what Claude is doing gained two messages. "Needs your input" means that the task is waiting for you. "Nothing new from Claude for 2 minutes" appears once Claude has sent nothing for two minutes while no tool is running, and the time counts up from there.

**A message stuck behind an SSH host.** In Code, a message that has waited over a day for its host is held. It sits above the message box, and it goes out when you press Send now. For shorter gaps on Mac and Linux, where the reconnection passes through a slow proxy command or jump host, your message or Retry waits as long as 90 seconds. A `ConnectTimeout` in the SSH config overrides that.

**A pane you want to keep watching.** The Terminal, Browser and iOS Simulator panes in Code received a Minimize button. The pane shrinks to a small live view in a corner of the chat, where you can move and resize it, or goes to the session rail when that is shown. You can expand or close it in either place. Third-party deployments did not yet have the button at release.

**An unexpected restart.** On macOS and Windows in 3P deployments, a downloaded update installs after ten minutes with no Claude window in use and no task running, and Claude restarts itself. An administrator's `disableAutoUpdates` stops new downloads but does not cancel an update that has already downloaded.